Cargo and trade questions about Kpler data are served by several read-only tools that Claude can call. Trades, flows and port calls appear in the names `kpler_get_trades`, `kpler_get_flows` and `kpler_get_port_calls_v1`, and LNG diversions in `kpler_get_lng_diversions`. Fleet metrics appear in two names, `kpler_get_cargo_fleet_metrics` and `kpler_get_fleet_metrics_vessels`. The plugin that supplies them is the Kpler MCP connector in the Claude marketplace.